**Writing to and reading from a session with a single base URL**

A small HTTP wrapper for the Claude Managed Agents beta (`anthropic-beta: managed-agents-2026-04-01`) needs one function to push events into a session and another to fetch the session's events. The two functions can share one URL. The sending function issues a POST with a JSON body of the form `{"events": [...]}`, holding client events such as `user.message`, `user.tool_confirmation` or `user.custom_tool_result`. The fetching function issues a GET. That shared URL is `https://api.anthropic.com/v1/sessions/$SESSION_ID/events`.